Teachers use a classroom tool in which Claude produces printable quiz sheets over several turns of conversation. The developer's eval dumps every sheet into one shared folder, and afterwards nobody can tell which reply created which file.

The claude-api skill's eval format (`/claude-api build-eval`) ties a generated file, called an output artifact, to the trace turn that produced it. The runner writes the file under the variant directory (`baseline`, or a `v<N>` directory such as `v2`) and lists it in that turn's `attachments`:

```json
{"role":"assistant","content":"...","attachments":[{"kind":"html","ref":"baseline/out/case_3.html"}]}
```

The `ref` starts from the flow root, `.claude/hillclimb/<flow>/`, which is why the path begins with `baseline/`. Input files are handled differently and belong on the `results.jsonl` row. The full viewer, `build-report.mjs`, renders the attached sheet; the lite report only links the trace file, leaving the reviewer to open the path.